An escape-room company wants Claude to crunch completion times in a sandbox, and its developer stalls while hunting for the opt-in string to send with the request. There is nothing to find. The code execution tool on the Claude API has stable status, and `code_execution_20250825`, `code_execution_20260120` and `code_execution_20260521` all work with no `anthropic-beta` header. A plain Python SDK call is enough:

```python
client = anthropic.Anthropic()

response = client.messages.create(
    model="claude-opus-5-6",
    max_tokens=4096,
    messages=[{"role": "user", "content": "Use the code execution tool to find the median of these times in minutes: [48, 55, 60, 41, 57]"}],
    tools=[{"type": "code_execution_20250825", "name": "code_execution"}],
)
```

If an older script at the company still sends one of the legacy code execution beta headers, it can stay, since those headers remain valid opt-ins.